**We pull records from several systems and I've never fully trusted that their timestamps agree. How is Claude meant to deal with that when it takes a defect through the corrective-action chain?**

Step 4 of the `inspection-to-capa` skill, in the Claude for Manufacturing plugin, tells Claude to align prior tickets, inspection data and production history onto one zone-aware timeline and to verify the clocks before correlating anything. Where alignment cannot be verified, Claude is to refuse to correlate and say which conclusions survive anyway. Analysis that does not depend on time still runs in that case, and the output says which analysis is which.